**From Idea to Code: Plan, Design and Build at Three Maturity Levels**

Anthropic's article "The path to an AI-native SDLC: where and how to start" (December 17, 2026, by Louis Claxton, Reshmi Krishna and Bernard Park) describes each stage of the software development lifecycle at three levels. At Crawl people prompt, at Walk people approve, and at Run people set limits or policies.

*Plan.* Ideas lose context or stall before product owners can decide on them. At Crawl, a product owner drafts a PRD with Claude. At Walk, a person asks Claude to draft intent.md, a file stating what to build, using a governed skill; the product owner accepts or closes it. At Run, the product organization distributes its definition of an intent as a plugin, Claude drafts intent.md automatically, and the file is merged into the git feature branch as a source of truth for Claude Code.

*Design.* At Crawl, an engineer produces a design doc with Claude, while security, compliance and privacy impact assessments stay separate. At Walk, the accepted intent.md triggers Claude to write one spec.md covering requirements and design, applying the policies those teams maintain. For Run, Anthropic described its own practice: for Claude Code it now planned more in PRs and prototypes and less in design docs, and acted on feedback from many internal users. If Claude rates a launch low risk, the team can approve its own project security review.

*Build.* Engineers who guide and approve every step can manage only a few tasks at once. At Crawl they agree the files to change and tests to run before any code is written, then review each edit and command. At Walk Claude builds from spec.md in auto mode with shared skills, hooks and a well-maintained CLAUDE.md. At Run engineers run several sessions at once, each in its own environment, within set limits and with a clear definition of done.